**Designing a research system: one lead agent, several specialists, maybe an advisor and a dynamic workflow on top. How much of that can I build on Amazon Bedrock?**

The lead agent with specialists is the part you can build. Claude Managed Agents on Amazon Bedrock (beta) offers a single multiagent type, `coordinator`, in which a coordinator lists other agents that run as subagents in its session. The `multiagent_20261001` type is not available, and neither are advisors. Dynamic workflows are also unavailable on Amazon Bedrock.

Drop the advisor and the dynamic workflow from the design, and structure it around the coordinator. AWS's "Add tools and skills" page includes sample requests for the `coordinator` type.